A market-analysis service runs unattended overnight, and its loop keeps asking Claude to carry on for as long as the API allows. The owner wants to be sure that one sprawling report can't keep sending requests until morning. With Resumable Messages, the Claude API beta enabled by the `resumption-2026-10-08` header, a turn can pause many times, and each pause can return a new resumption token. The API bills each request that it serves, retries included.

The client should therefore set its own limit for the turn and stop resuming on reaching it. The loop then has two exit conditions: `stop_details` has no token of type `available`, or the service's own limit for that turn has been hit. In the second case the service stops even though a token is still on offer.